**Does the cut list need to be uploaded to every helper?**

A cabinet shop's quoting tool splits a large kitchen project among several agents: one prices lumber, one prices hardware, one estimates labor. All of them need the same cut-list spreadsheet. Seeing that each agent has a separate thread, the developer starts planning a way to copy the file to each of them.

No copying is needed in a workflow run, the Claude Managed Agents (beta) term for one execution of an agent-written program that runs many agents. Each agent does work in its own session thread, on a prompt that the program wrote. Files are different: a run's agents all work with the same files, in the session's sandbox. The one cut list in that sandbox serves the lumber, hardware, and labor agents alike. Results also travel another way, since each agent returns its result to the program.